**I'm new to this and mostly care about the people in my Cloze account. Which tools in the Cloze MCP Server are named for people?**

Look for the `person_` prefix. The Cloze MCP Server, which the Claude Marketplace lists as Cloze MCP for Cloze Relationship Management, has seven person tools: `person_add`, `person_change`, `person_count`, `person_find`, `person_find_steps`, `person_tags` and `person_views`. Two of the names are easy to confuse, since `person_find` and `person_find_steps` are separate tools. These seven belong to a set of 20 tools in total, and the server has a parallel group of seven whose names begin with `project_` instead.